**How to Prepare a First Pull Request to anthropics/claude-for-legal**

These steps follow CONTRIBUTING.md in Anthropic's Claude for Legal repository, a brief document addressed to people writing or editing its plugins. It concentrates on the design principles with the greatest effect on output quality rather than on style, and it adds a few workflow notes.

**Step 1: Read before editing.** Open the plugin's `CLAUDE.md`, the plugin-level file of shared instructions, before touching any skill in that plugin. Four parts of it shape what a skill should say and what it should leave out: the practice profile, the integrations table, the shared guardrails and the decision-posture statement.

**Step 2: Set the version.** A material change calls for a bump to the plugin version. Use a patch bump when you add behavior. Use a minor bump when you add a new skill or a new required input.

**Step 3: Run the validators.** Two scripts check the structural invariants that the plugin loader depends on:

```
scripts/validate.py
scripts/lint-tool-scope.py
```

**Step 4: Open the pull request and sign the CLA.** The first time you open a pull request, the CLA Assistant bot posts a comment that links to the repository's CLA, kept in `CLA.md`, and asks you to confirm. Reply with this text:

```
I have read the CLA Document and I hereby sign the CLA
```

The check then passes. Signing is needed only once, so later pull requests skip that part of the last step.